**Holding the current behavior past January 21, 2027**

Rebecca administers Claude Code for a retailer on an Enterprise plan. Her members sign in to claude.ai with `/login`, and skills supplied by their MCP servers are off today without any configuration. She hasn't reviewed those servers and assumes that doing nothing will keep the skills off.

That assumption has an end date. On January 21, 2027, MCP skills turn on by default for Team and Enterprise plans. To keep them off for servers other than claude.ai connectors, Rebecca sets `disableDirectMcpSkills` to `true` in managed settings before that date:

```json
{
  "disableDirectMcpSkills": true
}
```

The servers keep their tools under this setting. It does not cover claude.ai connectors, for which an Owner uses the **Skills over MCP** switch in **Organization settings > Connectors**.